**Why an untrusted workspace shows `⏸ Pending approval` for MCP servers**

A repository could once approve its own `.mcp.json` servers by committing a `.claude/settings.json` file, and Claude Code's MCP listing commands would then spawn those servers. Version 2.1.196 closed this as a security fix, and untrusted workspaces display `⏸ Pending approval`. The commands that stopped spawning self-approved servers are `claude mcp list` and `claude mcp get`.